**Stop Claude Desktop auto-updating in Claude for Government: possible?**

Yes. Turn on **Block automatic updates** on the **Config** page of the admin portal, which tenant administrators and organization owners use to set product behavior. With it on, Claude Desktop stops downloading and installing updates automatically. It is off by default.

Two limits matter. First, the setting applies to Claude Desktop on macOS and Windows; Linux and devices where no member is signed in are covered by separate automatic-update guidance. Second, turn it on only if your organization distributes Claude Desktop updates itself, because the app will no longer fetch new versions on its own.